Over 50 million listings across 200+ countries is the figure that StubHub's Claude marketplace page states for StubHub. The page ties that number to the range of live events users can discover in one place: concerts, sports, theater, comedy, festivals and more. Both the count and the country coverage are the StubHub page's own claims.